**Shortest config that limits a Claude Managed Agents agent to `bash` plus `read`?**

Turn the prebuilt toolset off by default, then opt in to the two tools by name:

```json
{
  "tools": [
    {
      "type": "agent_toolset_20260401",
      "default_config": { "enabled": false, "permission_policy": { "type": "auto" } },
      "configs": [
        { "name": "bash", "enabled": true },
        { "name": "read", "enabled": true }
      ]
    }
  ]
}
```

The `"enabled": false` in `default_config` does the restricting, because a bare `{ "type": "agent_toolset_20260401" }` enables all eight built-in tools. With this configuration, `write`, `edit`, `glob`, `grep`, `web_fetch` and `web_search` stay off. The default also sets the `auto` permission policy, under which the server evaluates each call and runs the ones it finds safe without human review.